A student writing a quiz game about AI history needs Anthropic's own documents for the Claude 2 and Claude 3 generations. He knows the title wording used for Claude 4 and later, searches with it, and concludes that the older generations were never written up.

They were, under another label. Anthropic's detailed documentation of later models is titled "System Card", but these two documents are titled "Model Card". The Claude 3 Model Card, at https://www.anthropic.com/claude-3-model-card, documents the Claude 3 models and includes the latest 3.5 addendum. The Claude 2 Model Card, at https://www.anthropic.com/claude-2-model-card, documents the Claude 2 models. Both addresses end in `model-card` instead of `system-card`. The Model cards page of the Claude Platform documentation, https://platform.claude.com/docs/en/resources/overview, lists both kinds together.